Real WhatsApp messages go out to the signers whenever a document is sent from Claude through RIA Sign, the Claude marketplace plugin for electronic signing. On the sender's side, access depends on an account: the plugin authenticates by OAuth, and the account involved is the user's own RIA Sign account.